A staff engineer faces a large cleanup of an aging codebase, far more than a few minutes of work. Before proposing an AI tool for it, she wants to know how long such a tool can keep going and whether it holds on to what it did earlier.

The FAQ of Anthropic's article "How to scale agentic coding across your engineering organization" says that agentic coding tools like Claude Code can work for extended periods, maintaining context and building on previous work. Anthropic cites Rakuten's seven-hour autonomous refactoring session as a demonstration of sustained technical work without human intervention. Refactoring means restructuring existing code, which is the kind of job she has in mind. The seven hours are one company's example: Anthropic states that the duration depends on task complexity and project requirements, so the figure for her project may differ.